# Worked example: a waiver question with thin research results

Suppose an attorney runs the privilege-log-review skill, from the litigation-legal plugin in Anthropic's claude-for-legal repository, on a log where one entry claims attorney-client privilege and may have been waived.

**Why the question matters.** The skill notes that attorney-client waiver is often broad, because subject-matter waiver can reach related communications on the same topic, whereas work-product waiver is narrower. It requires Claude to confirm the forum's waiver doctrine for each privilege claimed before recommending that anything be produced.

**The search.** Claude queries the configured research tool, which could be Westlaw, CourtListener, Trellis, Descrybe or a firm platform, and little comes back. Under the rule "no silent supplement," it is to report the findings and stop, without turning to web search or model knowledge unasked. The skill supplies this wording:

> "The search returned [N] results from [tool]. Coverage appears thin for [rule / doctrine]. Options: (1) broaden the search query, (2) try a different research tool, (3) search the web — results will be tagged `[web search — verify]` and should be checked against a primary source before relying, or (4) leave the `[UNCERTAIN]` marker and stop here. Which would you like?"

The choice belongs to the lawyer, who decides whether lower-confidence sources are acceptable.

**If the attorney picks option 3.** Each web citation appears in the review tagged `[web search — verify]`. According to the skill, citations tagged `verify` carry higher fabrication risk and should be checked first. Claude may never strip or collapse the tags, since they tell the attorney which authorities to re-confirm before service.

**The entry's status.** The waiver call keeps its `[UNCERTAIN]` flag until counsel confirms it.